Leila writes tests for a Ruby service that calls Claude. On an early prerelease of the library, she edits code to switch server addresses between environments, converts nested response objects to hashes with a homemade method, and struggles to stub HTTP calls.

One release of the Anthropic Ruby SDK (anthropic-sdk-ruby) dealt with all of these. Version 0.1.0-beta.7 (2025-05-15) enabled setting the base URL from an environment variable, exposed recursive `#to_h` conversion, and added webmock support for testing. It also exposed base client options as read-only attributes, so her tests can read them but not assign to them, and it raised the default connection pool size limit to a minimum of 99.

Upgrading carries one caution: the same release made a breaking rename of `Vertex::Client` and `Bedrock::Client` to `VertexClient` and `BedrockClient`.